**Worked example: sizing a fix against the noise floor**

A developer is hill-climbing a Claude-powered app, changing it in rounds against a fixed eval. The figures here are illustrative. The train split, the cases open to study, has 100 cases scored pass or fail. The noise floor, meaning the movement that chance alone produces, is about ±4 points of pass rate.

An analyzer subagent reads the train transcripts. It looks at the worst cases on pass rate plus a couple of the best for contrast, then names the one behavior that most often costs the metric.

**Round 1.** The behavior is answering without calling the lookup tool, seen in 12 failing cases. A fix gains no more than those cases now lose, so the ceiling is 12 points, well above 4. The analyzer proposes one unified diff in which every hunk serves that behavior. The diff is short, adding one missing fact about when the tool applies. Brevity is no objection, because effect is the measure: one fact, a new tool or another `effort` setting can be a complete fix.

**Round 4.** The most costly remaining behavior appears in 3 failing cases. A perfect fix would gain 3 points, which is inside the floor, so keeping or reverting it would come down largely to chance. The analyzer reports this and proposes no change.

No single behavior now clears the floor, so the loop treats the situation as a stall. It categorizes the remaining failures rather than padding the change, and it offers the user more reps or more cases, which are the means of lowering the floor.

In every round, focus cases come from `trajectory/scores.tsv` filtered to train rows, since using test-row movement to shape a proposal would leak the held-out signal.